Exactly one run per night is not guaranteed if an agent is scheduled at, say, 2 AM in a zone that observes daylight saving time. On the spring-forward date that hour does not exist and Claude Managed Agents (beta) triggers nothing; on the fall-back date any time that occurs twice produces two firings. Where either result would be unacceptable, change the scheduled deployment's `schedule`: move the cron time out of the 1–3 AM local window, or switch to UTC.